A travel agency's booking-search MCP server reaches Claude through one MCP tunnel in Claude Enterprise that runs on three Linux hosts. After a single successful tool call, the on-call engineer read the log on the first host and marked all three as done.

When a tunnel runs on several clusters or hosts, verification covers each of them. Read the log of `mcp-proxy`, the tunnel stack's proxy, on every one, and have a member repeat the tool call in claude.ai until each shows a new `request completed` line. On a Docker Compose host, run this within 2 minutes of a call:

```bash
docker compose logs --since 2m mcp-proxy | grep "request completed"
```

Match the connector's hostname in `request_host`, and look for `status` `200` or `202`. One exception applies: if the procedure you're following names the install to test, test that install.